**Chain of thought (CoT) prompting: when to use it**

Chain of thought (CoT) prompting has Claude explain its thinking step by step. Two factors decide whether to use it, according to a reference answer in the evaluation set of the July 2024 Claude Cookbook guide "Retrieval augmented generation". The first is whether the task requires in-depth thinking that a human would need to work through. The second is the latency implications of CoT.